The tres-report-create skill of the TRES Finance plugin for Claude Code asks Claude to persist what it learns once a new report triggers cleanly to `DONE`. In the short term, Claude saves the recipe with the MCP `memory` tool: trigger query, `exportFormat`, working variable types and any required filters. For a durable record, it proposes to the user a new row for the skill's tables, giving the report name, `exportFormat`, trigger query and required params, so that the skill stays current.